Does a tool-using request to Claude Sonnet 5.6 need a beta header or an extra field so that Claude can reason between tool calls? It does not. Claude Sonnet 5.6 is among the Claude API models whose thinking is always on, in a mode where Claude determines when and how much to think. In that mode, thinking between tool calls, which the API calls interleaved thinking, is automatic. The same holds wherever a request runs in the mode, whose name is adaptive thinking and whose setting is `thinking: {"type": "adaptive"}`.